**My app needs an iOS service that's still off in the simulator Claude booted. How do I enable it?**

Claude Code Desktop (Claude Desktop v19.28495.0 or later) can turn off unused iOS services in iPhone and iPad simulators to save memory. You can turn them back on from the iOS Simulator pane, a public beta on macOS:

- **One service:** open **Device > iOS services**, or click the **Some services off** button if you see it, then select the service.
- **Every service in that simulator:** open **Device > iOS services** and select **Turn all on**.

If the **iOS services** menu shows **On at next start** for a service, restart the simulator before using it.